**I'm new to the Neon connector in Claude. Which of its tools deal with auth, docs and logs?**

The tool list on the Neon connector's Claude marketplace page has a pair of names for each of those areas. For auth there are `configure_neon_auth` and `get_neon_auth_config`. Documentation has `get_doc_resource` and `list_docs_resources`. The log tools are `list_log_fields` and `list_log_field_values`. A tool called `fetch` is on the list as well. The listing describes matching abilities: the connector can provision Auth, search the Neon docs, and query logs from Serverless Functions and Object Storage for debugging, all through natural language commands in Claude.